**Q: My understanding is that the docx skill in the resume-generator demo has Claude apply tracked edits a handful at a time rather than all in one go. Is that correct?**

Yes. In the resume-generator demo of the anthropics/claude-agent-sdk-demos repository, the docx skill tells Claude to group tracked changes (marked insertions and deletions in a Word file) into batches of 3-10 related changes. Each batch is implemented together in a single script. The skill gives three reasons: a smaller batch makes errors easier to isolate when debugging, batching allows incremental progress, and a batch size of 3-10 changes stays efficient. It also says to test each batch before moving to the next.